Hitting a rate limit or a transport error in Claude Code leaves you on your current model. So do Anthropic API authentication and request-size errors, and a denial from your organization's policy check. Other failures can be rerouted: an overloaded or unavailable primary model, other non-retryable server errors, a model your account cannot use, a request flagged by a safety classifier, and an LLM gateway's own 400, 401, 402, or 403 rejection. In those cases Claude Code can send the request to a fallback model.